**Briefing: research limits in the `earnings-preview-single` skill**

**What it is.** `earnings-preview-single` is a skill in the partner-built S&P Global plugin, found at `plugins/partner-built/spglobal/skills/earnings-preview-beta` in Anthropic's `anthropics/financial-services` GitHub repository. Given a single company, it reviews the latest earnings transcript, competitors, valuation and recent news, then delivers a concise equity research earnings preview as one self-contained HTML report aimed at 4-5 printed pages.

**Where the data comes from.** The skill names two permitted sources and labels the list "ZERO EXCEPTIONS". One is the Kensho Grounding MCP, called through `search`. The other is the S&P Global MCP, `kfinance`. MCP is the open standard on which the plugin's skills are built. Traceability is the test for inclusion: a piece of information belongs in the report only if it leads back to a `kfinance` function call or a Kensho `search` call.

**What is off limits.** Claude may not use generic web search tools, and the skill lists `WebSearch`, `WebFetch`, `web_search`, `brave_search` and `google_search` by name. Browsers, URL fetch tools and web scraping tools are excluded as well. A slow, empty or temporarily unavailable Kensho does not lift the restriction.

**What happens on an empty result.** Two responses are allowed when Kensho Grounding has nothing for a query. Claude can try a rephrased query, or it can note "data not available" in the report. The skill says never to fall back to web search.

**When writing begins.** Research and drafting are kept apart. All research and data collection, which the skill places in Phases 1-5, has to be finished before any part of the report is written.